An agent on the Claude API may need a new or revised tool after it has already produced thinking blocks. On a model with preserved thinking, replayed `thinking` blocks are checked against the conversation that preceded them, so the safe approach leaves everything already sent untouched. Resend the first request's `tools` array unchanged each time, and express every change as a single appended message with `role: "system"`. This append-only method is called tool changes by value, and it is a beta that requires the header `inline-tools-2026-09-15`.